Dashboards, experiments, flags and notebooks are named in the tools `use_amp_dashboards`, `use_amp_experiments`, `use_amp_flags` and `use_amp_notebooks`. AI visibility and AI feedback are named in `use_amp_ai_visibility` and `use_amplitude_ai_feedback`, and `use_amp_skill` completes the set of seven. This group of "use" tools belongs to the Amplitude connector for Claude, whose Claude marketplace listing names 24 tools in total.